**Verifying a cloud provider chosen in the Enterprise Admin Console**

To confirm that a signed-in developer's Claude Code sends model requests to the cloud provider that the organization chose in the Enterprise Admin Console, have the developer run `/status` in a `claude` session. The provider's name, followed at the end by `(chosen by your organization)`, should be in the **API provider** row. Organizations that also configured a base URL should find their own address in the output, under **Bedrock base URL** or under the matching row for whichever other cloud provider they use.